# Worked example: from a registered gateway to Claude Tag's first call

An admin has registered `https://gateway.example.com` as a Claude Tag gateway, a service that verifies Claude's identity token and forwards requests to internal APIs. In the connect dialog she created a new access bundle and added the gateway to it. Claude isn't using it yet, and four steps remain.

**Apply the bundle.** A bundle made in the **Connect a gateway** dialog has no places until an admin picks them. She applies it to her team's Slack channel. Claude uses a gateway only where its bundle applies, subject to the limits for channels with guests and Slack Connect channels.

**Tell Claude about the gateway.** Access alone isn't enough, because Claude also needs to know the gateway exists. She adds this to the scope's custom instructions:

```text
Internal APIs are behind https://gateway.example.com. Call GET /list-services there to see what is available.
```

Her deployment started from Anthropic's sample gateway, which serves `GET /list-services` for that purpose. Naming an OpenAPI document in the instructions would also work.

**Verify.** In the channel, she starts a new thread and requests a small read:

```text
@Claude call GET /list-services on https://gateway.example.com and tell me what it returns.
```

Her gateway logs subjects and decisions, so she confirms that the token passed every check and that its subject begins with her organization's **Subject prefix**, which has the form `wimse://identity.anthropic.com/org/<your organization ID>/agent/`.

**Handle an older thread.** New threads get the connection automatically. A colleague working in a thread that was already running asks Claude to use the gateway and includes its address. If Claude still can't see it, he sends `@Claude !restart` in that thread, and Claude continues from a fresh session with the organization's current configuration.